Grading practice proofs, a teaching assistant notices that a student never used one of the problem's hypotheses and also never got near the conclusion. She wants two concrete suggestions to write in the margin. Two of Pólya's moves, as described in the solver heuristics of Anthropic's math-olympiad plugin (solver_heuristics.md), fit.

"Drop a condition" means relaxing one hypothesis and asking whether the result becomes trivially false, and where. That location is often the key step, because it is the point where the condition is load-bearing.

"Work backwards" means starting from the statement to be proved and asking what would imply it, then what would imply that, and so on. If the chain meets something that can be proved directly, the solver has the proof, in reverse order.